# Comparison: limiting developers versus limiting repositories in the Claude Code sandbox

Managed settings give an administrator two different mechanisms over Bash sandboxing, the operating-system limits on Claude's shell commands in Claude Code. Developer changes are stopped setting by setting. Repository entries are ignored as a group on Claude Code v2.1.285 or later, once managed settings set `sandbox.enabled` to `true` and either `sandbox.network.allowManagedDomainsOnly` is `true` or `sandbox.allowUnsandboxedCommands` is `false`.

**Read paths**

*Developers:* `filesystem.allowRead` is locked by this managed setting:

```json
{
  "sandbox": {
    "filesystem": { "allowManagedReadPathsOnly": true }
  }
}
```

*Repositories:* the group restriction ignores three kinds of `allowRead` entry for sandboxed commands. These are network paths, paths containing any wildcard except a trailing `/**`, and paths at or beneath a path that managed settings, `--settings` or user settings deny.

**Switches that loosen the sandbox**

*Developers:* eight keys are locked by writing `false` for each in managed settings. They are `filesystem.disabled`, `enableWeakerNestedSandbox`, `enableWeakerNetworkIsolation`, `allowAppleEvents`, `allowNestedUserNamespaces`, `allowNewRepositories`, `network.allowAllUnixSockets` and `network.allowLocalBinding`.

*Repositories:* under the group restriction, a `true` value in the repository's `.claude/settings.json` or `.claude/settings.local.json` is ignored for `enableWeakerNestedSandbox`, `enableWeakerNetworkIsolation`, `allowAllUnixSockets` and `allowLocalBinding`.

**Switches that turn protection off**

A repository can also try `false` for `enabled` or for `failIfUnavailable`, the key that makes Claude Code exit when sandboxing fails its startup check. Under the group restriction, Claude Code ignores that `false` when the same key is `true` in user settings.